To let Claude call tools on a remote Model Context Protocol (MCP) server from a Rust application, declare the server in the Messages API request itself. This route uses the beta MCP connector: pass `mcp_servers` along with a matching `mcp_toolset` in `tools`. The client-side MCP helpers, which convert MCP types in languages such as Python and TypeScript, are absent from Anthropic's Rust SDK.